The Spacefast plugin for Claude works with the user's Spacefast account. Its listing in the Claude marketplace tells users to connect that account in order to publish and manage their team's Spaces. "Spaces" is Spacefast's own term, and it appears in many of the plugin's tool names, such as `choose_space` and `archiveSpace`.